Where a Claude API key is stored does not change whether it should go. After the main migration out of a `limited` cloud sandbox in Claude Managed Agents, which is in beta, the remaining keys belong either to the organization running the session or to an organization on its trusted list. Move the calls that depend on them out of the sandbox, then remove the keys, including any that are kept in a vault as vault credentials.